Aisha, an in-house lawyer, has watched a developer friend hand long jobs to an AI agent in a terminal window. She has never used a command line and asks whether anything comparable exists for someone in her role.

According to Anthropic's guide "Deploying Claude across your organization," the answer in 2026 is Claude Cowork. The guide recounts that Claude Code put an agent at the command line in 2025 and that developers started delegating hours of work at a time. In 2026, it says, Claude Cowork brings that same capability to the desktop for everyone else at a company. The roles it names are analysts, lawyers, account executives, product managers and marketers, "and more," so Aisha's profession is on the list. Her route is the desktop: Claude Cowork connects to a user's desktop and files for end-to-end task completion.